The Intuit QuickBooks Plugin for Claude provides fast read-only answers on payroll and on QuickBooks Capital. On the payroll side, users can look up payroll details, and they can add an employee or set base pay when they need to. For QuickBooks Capital, they can check their loans and peer lending benchmarks.